# Design Note: Splitting a C# Solution Along the Anthropic SDK's Namespaces

Our product calls Claude from C# in several places, and some of them run against Vertex or Foundry. We propose one project per concern, so that each references only the parts of the Anthropic C# SDK that it uses.

**Conversation project.** This builds non-beta conversations for `client.Messages.*`. A single import, `Anthropic.Models.Messages`, provides `UserMessageParam` and `AssistantMessageParam` for messages, `ContentBlock` and `TextBlock` for content, and `Model`.

**Jobs project.** This handles batches and files, whose types are placed differently in the SDK. The Batch API is filed beneath Messages, while the Files API, reached through `client.Files`, has a namespace to itself.

```csharp
using Anthropic.Models.Messages.Batches; // Batch API types
using Anthropic.Models.Files;            // Files API types
```

**Platform projects.** `AnthropicVertexClient` is defined in `Anthropic.Vertex` and `AnthropicFoundryClient` in `Anthropic.Foundry`. Because the SDK distributes each as a separate NuGet package, we give each platform its own small project, and a component that uses only Foundry never references the Vertex package.

**Error policy project.** All decisions about failed calls are gathered here, around `Anthropic.Exceptions`. That namespace defines `AnthropicApiException`, `AnthropicRateLimitException` and `Anthropic5xxException`, plus further exception types.

| Project | SDK namespace |
|---|---|
| Conversation | `Anthropic.Models.Messages` |
| Jobs | `Anthropic.Models.Messages.Batches`, `Anthropic.Models.Files` |
| Vertex | `Anthropic.Vertex` |
| Foundry | `Anthropic.Foundry` |
| Error policy | `Anthropic.Exceptions` |

**Out of scope.** Beta calls through `client.Beta.Messages.*` use the types in `Anthropic.Models.Beta.Messages`, so they would get a project of their own if we adopt them.